A team that wants to move a shared Claude API workload off a legacy workspace key and onto a service account key may not yet have a service account for it. Two things must then happen, and an organization admin does both: the service account is created, and it is added to the workspace. Creation takes place in the Claude Console on the Service accounts page (`platform.claude.com/keys/service-accounts`). The resulting service account key works in one workspace or in the workspaces where the service account's role allows API use.